Unloading a plugin halfway through a Claude API session raises two questions: what happens to its definitions, and what happens if Claude calls one anyway. On preserved-thinking models such as Claude Fable 5.2, where earlier reasoning stays valid only while the recorded tools are resent unchanged, the definitions are left in the `tools` array, and a stray call simply receives a normal "not available" error. Claude learns of the withdrawal from an appended `role: "system"` message, placed after a user message, that carries a `tool_removal` block. Sending that block needs the beta `mid-conversation-tool-changes-2026-07-01`.